"Help with whatever the office needs" is the entire brief for an assistant at a driving school. Since the tasks could be anything, the developer considers giving it internet access just in case.

In Claude Managed Agents, a general-purpose or open-ended job keeps both web tools off. The TypeScript SDK expresses this in the `agent_toolset_20260401` entry of the `tools` array passed to `client.beta.agents.create`:

```typescript
{
  type: "agent_toolset_20260401",
  default_config: { enabled: true, permission_policy: { type: "auto" } },
  configs: [
    { name: "web_fetch", enabled: false },
    { name: "web_search", enabled: false },
  ],
}
```

Setting `enabled` to `true` on `web_fetch` or `web_search` is right only when the job as described needs the web. The developer tells the school how to switch a tool on should such a job appear. The `auto` policy can pause a call for approval; unattended runs answer `deny`, and no run should `allow` every paused call.